# Troubleshooting: the API rejects a `system.message` event

**Applies to:** Claude Managed Agents, in beta with the `managed-agents-2026-04-01` header. A `system.message` is an event that appends privileged system-level context to a session.

## The error is `model_does_not_support_mid_conversation_system`

This validation error means that the agent's primary model cannot take system content injected mid-conversation. Investigate the primary model and ignore subagent models. The event is delivered only to the primary thread, so the API never checks what subagents run on, and changing a subagent's model does not affect this error.

## The session is idle with `requires_action`

A `requires_action` stop reason shows that tool events are pending and the session is waiting on your application. In that state, a `system.message` is accepted when it follows a tool result event inside the same request. Sending it alone fails, and pairing it with a `user.message` fails as well, until the pending tool events are resolved.

There are two fixes. Place the `system.message` after the tool result event in one `events` list, or resolve the pending tool events first and send the system message afterward.

One exception exists. A session with async tools, where the agent calls its tools from scripts that it writes, can accept a `user.message` followed by a `system.message` while it is idle with `requires_action`.

## Check the size of `content`

The event's `content` field, named `Content` in the C# and Go SDKs, accepts from 1 to 1,000 text items. An empty list falls below that range, so code that builds the list dynamically should confirm it holds at least one item and no more than 1,000.